**Troubleshooting: "File not found" or `ERR_FILE_NOT_FOUND` when opening a Managed Agents session with `--web`**

*Symptom.* You run `ant beta:sessions connect` with `--web` to see a Claude Managed Agents session in the Claude Console's session viewer, and either nothing opens or the browser tab shows an error such as "File not found" or `ERR_FILE_NOT_FOUND`.

*A cause of that error.* The latest version of the ant CLI opens the viewer by way of a file in your system's temporary directory, which redirects the browser to the viewer's URL. A browser without access to that directory shows the error in place of the viewer.

*What constrains the fix.* The URL that the CLI prints can be opened a single time, and only within 2 minutes of printing. The failed attempt through the temporary file does not use up that one opening.

*Fix.* Try these in order, on the machine where the CLI runs:

1. Copy the URL from the terminal into a browser's address bar before the 2 minutes are up. If this machine has no browser, go directly to step 3, because the local server accepts no connections from other machines.
2. If the viewer still fails to appear, or the 2 minutes are over, press Ctrl+C and get a fresh URL to paste:

   ```bash
   ant beta:sessions connect sesn_011CZkZAtmR3yMPDzynEDxu7 --web --no-browser
   ```
3. If the fresh URL also fails, press Ctrl+C, drop `--web`, and work in the terminal view.

*Afterwards.* Once the viewer is open, reloading that tab works. Opening it somewhere else, such as another browser, means running the command again.